Replay Theater, a Claude Code mod in the anthropics/claude-code-playground repository, uses the band above the prompt for its end-of-turn hint, which looks like this:

```text
▶ Replay: 5 edits (press r)  [ Replay ]
```

That band is shared among mods. If another mod also draws in it, only one of the two is shown.